**Does my model support resuming a turn with a token?**

Check the model ID against this set of 14. One Haiku model qualifies, `claude-haiku-5-5`. Three Sonnet models do: `claude-sonnet-5`, `claude-sonnet-5-5` and `claude-sonnet-5-6`. The four Opus IDs are `claude-opus-4-8`, `claude-opus-5`, `claude-opus-5-5` and `claude-opus-5-6`. Mythos contributes `claude-mythos-5`, `claude-mythos-5-1` and `claude-mythos-5-2`, and Fable contributes `claude-fable-5`, `claude-fable-5-1` and `claude-fable-5-2`. These are the supported models for Resumable Messages, the Claude Platform beta whose header is `resumption-2026-10-08`.